**Hybrid search test: INC-2023-Q4-011**

Hybrid search, which merges vector (semantic) search with BM25 (lexical) search, was tested in the Claude Academy course on Claude with Google Cloud's Vertex AI using the query "what happened with INC-2023-Q4-011?". It gave much better results than vector search alone. The vector-only run returned Section 10 (Cybersecurity Analysis) followed by Section 3 (Financial Analysis). The hybrid run ranked Section 10 first, which is the actual incident report, then Section 2 (Software Engineering), which is relevant context, and then Section 5 (Legal Developments), which is less relevant but still related.